**Q: I sent identical text to an older Claude model and a newer one, and the newer one counted more tokens. Doesn't that make upgrading more expensive?**

The higher count is expected, but it doesn't settle the cost question. On Claude 4.7 and later models, the same text costs about 30% more tokens. A token-based comparison therefore makes the newer models look pricier by construction.

Use cost per solved task instead: total spend, failed attempts included, divided by the tasks completed successfully. On that measure, the upgrade from Claude Sonnet 4.6 to Claude Sonnet 5 at default effort cost 16% less per solved task on Anthropic's SWE-bench Pro coding subset and scored 5 points higher. Run the same calculation on your own traffic for both models.